Tomás runs developer relations for a note-taking company. His MCP connector sits in the Claude directory with the Community label, and his director asks how some listings come to receive a closer look from Anthropic.

The closer look is Verified review. After an MCP server is submitted, scanned for policy compliance and by default approved as a Community connector, Anthropic may escalate the listing to Verified review if it is flagged as highly useful to Claude users. That escalation is assessed automatically.

Tomás should tell his director that escalation is possible but not guaranteed, since Anthropic may escalate such listings and the default outcome is Community. What his team controls is the connector's quality. If the listing is escalated, reviewers run a functional test of each tool, so every tool should work when called with valid parameters.